# Finding old and locked manuals by their error codes

An elevator maintenance firm hopes to list which service manuals are in outdated Office formats and which are locked. Its developer plans to tally two explanations seen by the firm's AI security server, the service that Inference hooks (Claude Enterprise only) calls with a file frame for each covered upload. File checks are in beta.

Both tallies will come up short. Under `sensitivity_labels.type` `unreadable`, the reason `legacy_binary` appears only when a file is in an older binary Office format and no Microsoft Purview label could be read. An old manual with a readable label gives `found` and never enters the count. The reason `encrypted` means the file is encrypted or rights-protected, but not every such file gives it.

Treat each tally as a lower bound. A deny rule that matches only `encrypted` has the same gap and can miss some protected manuals.